**Previews are enabled on my Managed Agents stream, yet my check for `content_block_delta` never matches. What's wrong?**

That type name belongs to Messages API streaming, and live previews in Claude Managed Agents use a different wire format. Incremental text arrives in `event_delta` events, and the delta nested inside has the type `content_delta`:

```json
{"type": "event_delta", "event_id": "sevt_01abc...", "delta": {"type": "content_delta", "index": 0, "content": {"type": "text", "text": "Here is the summary"}}}
```

An accumulator written for the Messages API therefore does not carry over unchanged. Adapt it to watch for `event_delta`, read the text from `delta.content.text`, and key it by `event_id` and `delta.index`. Once the buffered `agent.message` with the same ID arrives, drop the accumulated text and show the message's content.